**I picked "Your own tooling" in the EFS Connect storage dialog. It gave me IDs, but where's the spec to build from?**

The spec is the CloudFormation template, which sits under a different option. In the **Create in AWS** step of the Claude Console's **Connect storage** dialog, **CloudFormation** downloads the template, and **Your own tooling** shows the external ID and the role ARNs. A self-built Amazon S3 setup for Enterprise Frontier Safeguards (EFS, in beta) customer-owned storage needs both, so download the template and note those values.

Carry over every setting in the template, because **Test setup** compares parts of what you built against it. Wherever the template has a `${…}` placeholder, substitute your own value. The partition is `aws`.